**Q: My manager wants to know the last item on the sign-off list for moving our Claude Enterprise MCP tunnel behind a forward proxy. I told her it's grepping the tunnel client's log. Right?**

The log search comes next to last. The final item is testing the tunnel with a tool call, and that applies to Helm and Docker Compose installs alike.

So the verification list runs like this. Filter the tunnel client's log with `grep -E "relay authenticated|at capacity"`. Confirm that the `relay authenticated` lines, which show that Anthropic accepted the connect token, list your route names, and that no `at capacity` line appears. On Helm, also confirm that each pod shows `2/2` under `READY`. Then test the tunnel with a tool call.